In a recipe-scaling app, the designer wants Claude's reasoning in gray italics and the final ingredient list in normal type. The developer had planned to collect everything into one string and guess where the reasoning stops by searching for a heading.

No guessing is needed, because the Claude API labels each piece of a stream. When the request sets `thinking={"type": "adaptive", "display": "summarized"}`, content arrives in `content_block_delta` events. A delta of type `thinking_delta` holds part of the thinking summary in `delta.thinking`, and a delta of type `text_delta` holds part of the answer in `delta.text`.

With the Python SDK, where `stream` comes from `client.messages.stream`, checking `delta.type` routes each piece:

```python
summary, answer = "", ""
for event in stream:
    if event.type == "content_block_delta":
        delta = event.delta
        match delta.type:
            case "thinking_delta":
                summary += delta.thinking
            case "text_delta":
                answer += delta.text
```

The app can then style `summary` and `answer` differently as they grow.